**Keeping state across PTC requests**

A workflow that spans several Claude API requests has to keep using the same code execution container when it is stateful. The November 24, 2025 Claude Cookbook example of programmatic tool calling (PTC, beta `advanced-tool-use-2025-11-20`, where Claude calls tools from code) does this with the Anthropic Python SDK by passing `extra_body={"container": container_id}` to `client.beta.messages.create`. Single-turn use can skip that step. Containers have an expiry time, and an expired one means starting the workflow over. The ID, which begins with `container_`, and the expiry both come from `response.container`.

```python
container_id = response.container.id
print(f"[Container] Expires at: {response.container.expires_at}")
```